**The default SSH client in Claude Desktop, by platform**

The device's OpenSSH client is the default client for Claude Desktop SSH remote sessions on macOS and Linux. Because that client makes the connection, authentication uses the Kerberos (GSSAPI), certificate, and `ssh_config` support of the organization's own OpenSSH build. Windows has no single default: whether the app uses the OpenSSH client or its built-in SSH client there depends on the host.